Two departments at a furniture retailer built agents separately. The returns team's agent already passes work to a refund calculator and a photo checker, and now the operations team wants its own lead agent to call that returns agent.

Claude Managed Agents (beta) does not allow this chain, because delegation goes one level deep. An agent placed on a roster (the list of agents a coordinator may delegate to) must not have `multiagent` set itself, in either the `multiagent_20261001` form or the older `coordinator` form. The platform does not quietly flatten the hierarchy: the coordinator's `agents.create()` or `agents.update()` call fails with a validation error.

The operations developer can list the two leaf agents directly, provided neither has `multiagent` set. In Python:

```python
"subagents": {
    "type": "enabled",
    "predefined_agents": [refund_calculator.id, photo_checker.id],
}
```

The operations lead's `system` prompt then says what to hand to each one.